A cleanup checklist at a bicycle-sharing company ends with a single line: remove the install credential from Kubernetes. The checklist covers an MCP tunnel in Claude Enterprise that was installed with Helm using a stored setup token, and its author assumes that removal disables the credential.

Deleting the Secret is the right first step on Helm:

```bash
kubectl -n mcp-tunnel delete secret tunnel-setup
```

An install with another install name uses that name where the command says `mcp-tunnel`.

The checklist needs a second line, because deleting the Secret doesn't revoke the token. Its holder can still add or revoke a certificate authority (CA) on the tunnel until it is revoked or expires. An Owner must revoke it under **Setup tokens** on the tunnel's page.

For an install that runs on Docker Compose, skip the Secret and the `kubectl` command, but still have any setup token revoked.